With `401 Unauthorized` or `Invalid API key`, Claude in Microsoft Foundry is pointing you at the credential on the request. For API key authentication, compare your key with the one in the Foundry portal: go to **Build** > **Models** and open the deployment's **Details** tab. For Microsoft Entra ID authentication, confirm that the access token is valid and has not expired, since these tokens typically expire after 1 hour.